**I'm new to this. Can the Legal plugin for Claude draw on the other tools our legal department already uses, or does it only see what I type in?**

It can draw on other tools once you connect them. The Legal plugin's marketplace listing names three kinds: document management tools, chat tools and project tracking tools. The connection is made via MCP, and the stated purpose is to give the plugin richer context for its work, which includes contract review, NDA triage, compliance workflows, briefings and templated responses. The listing presents this next to the other setup step, which is configuring your playbook in a local settings file.